**Halfway through a long analysis, the CSV that the code execution tool wrote earlier was suddenly gone. The only event in between was a pause. Why?**

The likely cause is that your continuation ran in a new container. With the code execution tool on the Claude API, the response includes a `container`, and files made earlier in the turn are tied to it. When the API stops a long-running turn with `stop_reason: "pause_turn"`, those files carry over only if the continuation request sends the container's ID back.

Leave the ID out and the request gets a new container, and the earlier files are lost. Read the ID from the paused response's `container` and include it in the continuation, together with the unmodified paused response and the same tools.